Ingrid likes to hand Claude a job and walk away from her desk. In an interactive Claude Code session she has Claude write a small extension, but nothing loads, and a question she saw earlier about switching something on has stopped coming back.

The extension is a mod, and the question asked whether to enable hot reloading for mods Claude writes. If that question ends three times without an answer picked, hot reloading stays off and Claude Code doesn't ask again.

In Ingrid's case, she had set `askUserQuestionTimeout`, and the time passed before she answered. That setting applies because Claude Code asks in the same question dialog that the `AskUserQuestion` tool uses. There is one exception to the count: a question she dismisses herself doesn't count toward the three.